**Matching a use case to a Zoom Video SDK rendering path on Windows**

Applying custom effects or filters, running AI/ML processing on video, recording in a custom format and compositing video all call for the Raw Data Pipe, which hands YUV420 frames to the app. Building an ordinary conferencing interface, laying out a grid or gallery of video, or simply displaying video calls for the Canvas API, in which the Zoom Video SDK draws to the window itself. These pairings come from the decision guide in the partner-built Zoom plugin, found in Anthropic's knowledge-work-plugins GitHub repository.